Scaling high-quality care management to millions of people who have historically been left out is what one CEO says Claude's help allows his company to do. He pointed to two effects: faster design and shipping of software for healthcare and public assistance, and an architecture that is being shaped toward fully autonomous agents. The statement, on the Claude healthcare page, is from Neil Batlivala, who leads Pair Team.